Auto-pagination in the Anthropic SDKs is forward-only for Claude Managed Agents (beta) lists: the iterator follows `next_page` and never moves to an earlier page. Going back is a manual step, currently available only on `GET /v1/sessions`. Read the `prev_page` cursor from the response and send it as the `page` query parameter:

```
GET /v1/sessions?page=<prev_page value>
```

On the first page `prev_page` is `null`, so there is no cursor to send.